**One hook event for many kinds of isolated working copy**

Claude Code sets up a separate working copy, called a worktree, in several situations. The user can request one at launch with `claude --worktree`, or Claude can make one during a session through the `EnterWorktree` tool. A subagent configured with `isolation: "worktree"` gets one, as does an agent that a workflow runs in its own worktree. Background sessions can be isolated the same way, and `claude remote-control` gives each session it starts in `worktree` mode a worktree. In cases such as these, the hook event that fires is WorktreeCreate.